**Q: Where does a Claude Code `/feedback` report end up once I hit submit? Is it posted publicly on GitHub?**

When Claude Code sends a `/feedback` report to Anthropic, the data is encrypted in transit via TLS and stored in Google Cloud Storage, which encrypts stored data at rest by default.

The GitHub part is optional. A GitHub issue can be created along with the report, and if it is, it goes in the public repository. This describes reports that are sent to Anthropic; with a third-party provider such as Amazon Bedrock, or without Anthropic credentials configured, `/feedback` saves the report to a local archive on your machine instead.